A brewery's production planner was written against Claude Opus 4.6 on Claude Models on Google Cloud (Google managed). A home-made keyword filter guesses which questions are hard and appends "reason carefully" to them. The developer wants to delete the filter and later try newer Opus versions, possibly on Microsoft Foundry (hosted on Anthropic).

Adaptive thinking replaces the guesswork, since Claude itself determines for each request whether to think and for how long. Set `thinking` to `{"type": "adaptive"}` in the Messages API request. On both of those platforms, six Opus models support it: Claude Opus 5.6, Claude Opus 5.5, Claude Opus 5, Claude Opus 4.8, Claude Opus 4.7, and Claude Opus 4.6. The current model is covered, and so is each newer one in that range. Adaptive thinking takes no `budget_tokens`, so leave that field out.